Planning what to buy can start in Claude with two figures for a chosen brand or supplier: sales speed, and days of cover, meaning the number of days stock will last. A purchase order that is ready to create comes next. This purchasing workflow is described in the Claude marketplace listing for Katana Cloud Inventory, inventory management software for product businesses.